Section 3 of the sample Acme Insurance manual (`cost_optimization/assets/policy_manual.md` in anthropics/claude-cookbooks) is titled "Payout Calculation Rules", and its rules are fictional. It explains how a deductible is applied and when it is waived, and how Actual Cash Value (ACV) is determined, defining ACV as replacement cost minus depreciation. Two tables appear there as well. One sets depreciation for wear parts such as tires and batteries, and the other caps hourly labor rates for each of three regions.